A business development rep is scanning public information about a target company. It has posted job openings in the department she sells to, announced a new investment round and turned up in a trade article. She wants to know what each tells her and how to open a message.

The Common Room plugin's account-research skill has a signals guide that groups these as intent signals, its 3rd-party category. Hiring for relevant roles indicates a growing team and that budget exists. An announced funding round means new budget is likely available, and the suggested move is to reach out with congratulations. Company news or a press mention is a good hook for outreach. She could open by congratulating the company on the round or by referring to the article, and treat the hiring as a sign that the team has budget.